Priya runs operations for a small logistics firm and wants an internal tool that posts shift updates into her team's Zoom chat and looks up which channels exist. When she registers the app, she has to decide which permissions to ask for, and she has no idea what they are called.

Those permissions are called scopes. The team-chat skill in the partner-built Zoom plugin, a Claude plugin kept in the anthropics/knowledge-work-plugins GitHub repository, has a scopes reference that names two common ones for the Zoom Team Chat API:

```
chat_message:write
chat_channel:read
```

By their names, the first concerns writing chat messages and the second concerns reading chat channels, which matches Priya's two jobs. The reference introduces them with "Common scopes include", so the pair is a set of examples and is not presented as the complete list for Team Chat.